**Claude for Word: document questions with clickable citations**

Claude for Word is a Microsoft Word add-in, generally available on Pro, Max, Team, and Enterprise plans, that answers questions about the open document. A user can ask about a specific section, a clause, or a defined term, with prompts such as "What's the liability cap and is it mutual?" or "Summarize the key commercial terms in this agreement." Each answer carries clickable citations, and clicking one navigates directly to the section being referenced.